**Seeing an organization's Messages API usage over time**

An organization that wants its Messages API usage grouped by period of time can request a report that is aggregated into time buckets. In the Claude API, that report comes from a `GET` request to a path among the beta Organization endpoints. The operation is named Get Messages Usage Report, and anyone building on it should know that Anthropic's documentation marks it as Legacy.

```
GET /v1/organizations/usage_report/messages
```